**Picking an API key type for a Terraform configuration on the Claude API**

Ask whether the key or the configuration should determine the workspace. If the key should, give the Anthropic Terraform provider a workspace-scoped Developer API key, and it works in that key's workspace. If the provider block should, use a personal or service account key that is scoped to the organization and set `workspace_id` in the block. That pairing also lets the key manage those organization resources that accept it. Leave `workspace_id` out, and the provider regards the organization-scoped key as an organization-level credential instead.